**Q: I found event 1002 from EXCEL.EXE in the Application log at the time my user was working with Claude for M365. That means Excel crashed, right? Why doesn't that match what I was told to look for, a faulting module?**

Event 1002 is a hang, not a crash. The two IDs in the Windows Event Viewer Application log mean different things:

- **Event 1000** is a crash, and this is the event that names the faulting module.
- **Event 1002** is a hang.

So your entry says that Excel stopped responding. Compare it with the user's account of whether Office closed or froze, and with the Claude transcript. The meaning of event 1002 comes from a community answer on Microsoft Q&A, since Microsoft has no official page that names it.